Phase 2 of the Problem Inversion Strategies workflow in Anthropic's Bio-Research plugin matches an obstacle to one of three strategies. A technical barrier in the middle of a project calls for Strategy 1, unfix parameters. Being unable to achieve the original goal calls for Strategy 2, comparable goal. Having data whose meaning is unclear calls for Strategy 3, answer seeking question.